Claude maintained conversation quality across regional varieties of Latin American Spanish on Vambe's platform, according to the Claude Platform case study on the Chilean startup. The language varies significantly between Mexico, Colombia, Argentina and Chile, with different slang and different ways of asking the same question. Vambe did not need separate models or extensive fine-tuning for this. The case study mentions Sonnet 3.5 and Claude Opus 4.5 elsewhere but does not attach this result to a specific version.